A municipal parking app team is filling in the config file for a script that checks Anthropic's signed access records. One field asks for the log's identity, and an engineer suggests copying `organization_uuid` from the latest Activity Feed event.

The value would match, but it is the wrong place to get it. In the Access Transparency transparency log (beta), the organization UUID is what makes a signed checkpoint yours, so it must not come from the API under verification. Open the Organization page in the Claude Console at `platform.claude.com/settings/organization`, copy the UUID there, and build the log's origin string yourself:

```text
axt.anthropic.com/<organization UUID>
```

The same rule covers the origin: derive it locally, and never read it out of an API response.